**True or false: check your understanding of Claude ticket routing integration**

These statements concern a system that uses the Claude API to classify support tickets by intent and route them. *Push-based* means the support ticket system triggers your routing service with webhook events. *Pull-based* means your code collects tickets on a schedule.

**1. Pull-based integration is the more web-scalable option.**
False. Push-based integration has the advantage in web scalability. The strength of pull-based integration is that it is easier to implement.

**2. A push-based router can run without any publicly exposed endpoint.**
False. Choosing push means exposing a public endpoint, and that is its trade-off.

**3. Raising the pull frequency has no downside.**
False. When the frequency is too high, your code might make unnecessary calls to the support ticket system.

**4. Lowering the pull frequency carries its own risk.**
True. With a frequency that is too low, routing might become overly slow.

**5. The Claude cookbook has material for people building a ticket classifier.**
True. Anthropic's classification recipe, at https://platform.claude.com/cookbook/capabilities-classification-guide, supplies more example code and detailed evaluation guidance for classification tasks such as ticket routing.

**6. The Claude Console helps with building a routing workflow but not with evaluating it.**
False. The Console, at https://platform.claude.com/dashboard, is a place to start both building and evaluating the workflow.

Statements 1 and 2 together describe the push trade, scalability in exchange for a public endpoint. Statements 3 and 4 describe the pull trade, a simpler build with a schedule that can be set too fast or too slow.